Three questions can come up while configuring credentials for Claude Platform. Which credential takes precedence over the others? What schema must the profile configuration file follow? How is the configuration directory laid out? All three are settled in one place, the reference for Workload Identity Federation, usually shortened to the WIF reference.